**One of my households never had a financial plan built. I assume the /pre-meeting doc just shows 0% for probability of success, or drops the line?**

Neither. The Claude for Financial Advisors pre-meeting template has a rule for a household with no plan on file. The plan snapshot shows net worth as its only figure. Probability of success and goals still appear, and they read "not applicable — no plan on file". The template rules out both of the alternatives you mention: those two fields are never shown as 0%, and they are never left out of the document.